`client.messages.batches.results(message_batch.id)` is the Anthropic Python SDK call for reading the results of a Message Batch, a group of Claude API requests processed asynchronously. Its return value is iterated with a `for` loop. Every result carries the `custom_id` of its request and a `result.result.type`, which is `"succeeded"`, `"errored"`, `"canceled"` or `"expired"`. Below, `client` is an `anthropic.Anthropic()` instance and `message_batch` is the created batch.

```python
for result in client.messages.batches.results(message_batch.id):
    print(result.custom_id, result.result.type)
```